Update Service Account Workspace Member, the beta Claude API endpoint that changes a service account's role in a workspace, requires an OAuth access token with the `org:admin` scope. Such a token comes from one of two places: a workload identity federation rule, or this login command:

```bash
ant auth login --scope org:admin
```

Admin API keys are not accepted by the endpoint, so a script that holds only an Admin API key cannot change the role.